An author who has proposed a major change to the Model Context Protocol (MCP) may take the proposal back. In that case the Specification Enhancement Proposal (SEP) is labeled Withdrawn. Who acted determines the label. Action by the author yields Withdrawn, and a refusal from the Core Maintainers yields Rejected, so the two statuses record different events for a SEP.